**`asyncio.create_task(worker.handle_item())` and cancellation on shutdown**

`asyncio.create_task(worker.handle_item())` wraps a Python `EnvironmentWorker`'s session in a task that can be canceled when its container is stopped. In a self-hosted Claude Managed Agents sandbox (beta), that cancellation lets the worker upload changed memory files and remove the memory store directories before exiting.

```python
task = asyncio.create_task(worker.handle_item())
loop = asyncio.get_running_loop()
for signum in (signal.SIGINT, signal.SIGTERM):
    loop.add_signal_handler(signum, task.cancel)
with contextlib.suppress(asyncio.CancelledError):
    await task
```

`contextlib.suppress` absorbs the `asyncio.CancelledError` raised at `await task`.